**Keeping angle brackets from truncating an html-plan block**

Plans often contain text with angle brackets: component names, generics, arrows. Written bare inside a block of an html-plan page, one stray `<` ends the block early, and the pack step that produces the single-file page then fails with an error. The html-plan plugin (repository anthropics/claude-plugins-community) avoids this with one rule that covers all blocks: the source text is wrapped in `<script type="text/plain">…</script>` and placed first among the block's children.

```html
<doc-calls title="Scheduling">
<script type="text/plain">
~ <Composer/>                                  @ web/src/composer/Composer.tsx:41
</script>
</doc-calls>
```

Here `<Composer/>` survives intact because it sits inside the plain-text script.